How does a developer try a Claude capability before it joins the standard API? Take the advisory token allowance for agentic loops known as a task budget, which the Messages API offers in beta on select models. A request that uses it includes the value `task-budgets-2026-03-13`, written in the Python SDK as `betas=["task-budgets-2026-03-13"]`. Values like this one grant early access to experimental features and new model capabilities, and they are called beta headers.